An infrastructure lead, Viktor, wants commands that Claude Code runs anywhere in the company to reach only the npm registry and GitHub. He also wants no second attempt outside the fence when something is blocked, and no way for developers to extend the list. The `sandbox` object in Claude Code managed settings expresses each point:

```json
{
  "sandbox": {
    "enabled": true,
    "allowUnsandboxedCommands": false,
    "network": {
      "allowedDomains": ["registry.npmjs.org", "github.com"],
      "allowManagedDomainsOnly": true
    }
  }
}
```

`enabled` turns the sandbox on. Setting `allowUnsandboxedCommands` to `false` means a blocked command never retries outside the sandbox. `allowedDomains` limits the network to npm and GitHub, and `allowManagedDomainsOnly` stops users from adding domains. Viktor deploys this as `managed-settings.json` or as the same JSON through MDM or server-managed settings.